An astronomy club's question-answering bot has a reading list for volunteers, with four blank rows labeled Claude Fable 5, Claude Mythos 5, Claude Fable 5.1 and Claude Mythos 5.1. The maintainer expects to hunt down four separate Anthropic documents to fill them.

Two links fill all four rows. Anthropic publishes detailed documentation of its models in system cards, and for these versions the Fable and Mythos models of the same number are paired. Claude Fable 5.1 and Claude Mythos 5.1 are covered by the card at https://www.anthropic.com/claude-fable-5-1-mythos-5-1-system-card. Claude Fable 5 and Claude Mythos 5 are covered by the card at https://www.anthropic.com/claude-fable-5-mythos-5-system-card. The maintainer pastes the first address into both 5.1 rows and the second into both version 5 rows, checking for `5-1` to tell them apart.